Turning a Word memo or a PDF into slides, or building a new deck for a board or an investment committee, is work that a finance team can hand to Claude. A deck that depends on a complex template or complex formatting is the weak case, since support for those is limited. Both deck creation and document conversion fall under the PowerPoint capabilities of Claude for Financial Services.